A coding agent discovers at turn twenty that it needs an issue tracker exposed through an MCP connector server. Its `tools` array can stay as first sent. The request lists the connection details in `mcp_servers` and appends a `role: "system"` message whose `tool_addition` block has an `mcp_toolset` for its `definition`. Two beta headers make this valid: `inline-tools-2026-09-15` and `mcp-client-2026-09-15`. The second one takes over from `mcp-client-2025-11-20`, which it includes, and works on the Claude API and on Claude Models on Google Cloud (Anthropic managed).